**On-call note: looking after a beta MCP tunnel that is waiting for its replacement**

This note applies to our Claude Enterprise MCP tunnel whose page in **Organization settings > Tunnels** displays "This is a beta tunnel". It dates from the research preview and keeps working in claude.ai. Its replacement is planned for next quarter, and our job is to keep it running until then.

*Watch the certificate.* The tunnel's server certificate expires after 90 days. Confirm that renewal actually runs, whether the install is on Helm or on Docker Compose. A postponed replacement does not remove this duty.

*Leave the chart alone.* This kind of tunnel has no in-place upgrade, and the only way forward is a new tunnel. Reject any change to the old install's chart, including one that looks like routine maintenance. If the install is managed by Argo CD or by applied `helm template` output, no safeguard keeps chart 3 from replacing it. The research preview's chart 2 can be recognized by its name, `mcp-tunnel`, by its proxy image, `mcp-proxy`, and by having no tunnel client image.

*Use the waiting time for the pre-checks.* Four questions have to be answered before any migration path is followed:

1. Does the organization have access to MCP tunnels?
2. Was the install made with a Tunnels API key?
3. Does the IP allowlist have an entry for each install that uses a connect token?
4. Does the tunnel have a Beta token?

Record each answer in the migration ticket so that the engineer who builds the new tunnel starts from known facts.